Claude Duet, Anthropic's standalone proactive agent for work, draws on what is already in a user's Claude account: memory, skills, plugins, and connected apps. Anthropic says this gives it context on the user's work from the first message. In its December 10, 2026 post, the company suggested that new users pick one thing on their plate that day and ask Claude to take it on.